`gmail.com` is an example of an email domain that an organization cannot verify, and the Compliance API Activity Feed does not record account-level activities for members on such a domain. Account-level activities belong to a member's account rather than to one organization, for example `trusted_device_revoked` and `magic_link_login_succeeded`. The feed could record them for members on unverified domains until about 17:00 UTC on November 13, 2026, and entries from that period stay in the feed.